After tuning its prompts for a year on Claude Opus 4.7, a board-game publisher does not want to change models. It has a rules-question chat that should answer briskly and an agent that cross-checks whole rulebooks and should work harder. Both run on Amazon Bedrock.

One control covers both jobs: the effort parameter, which sets how many tokens Claude spends on text, tool calls and any thinking. Amazon Bedrock lists Claude Opus 4.7 for effort under the Messages API and under Managed Agents. The chat sets `output_config.effort` on each request. The agent sets `effort` on its model object or in a session's model override.

Should the publisher move clouds, Claude Opus 4.7 is also listed for effort on Amazon Bedrock (bedrock-runtime), Claude Platform on AWS, both Claude Models on Google Cloud offerings and Microsoft Foundry (hosted on Anthropic). Only Microsoft Foundry (hosted on Azure) omits it.